Risks Update is a half-page part of pages 6-7 in the earnings update report template of the earnings-analysis skill, which ships with the earnings-reviewer agent plugin in Anthropic's financial-services repository. It gives a brief assessment of two questions: whether any new risks have been identified, and whether existing risks have been mitigated or have worsened. The same pages embed 1-2 charts, namely Chart 7, valuation vs. historical, and Chart 8, an estimate revision comparison.